**Q: I'm reviewing a teammate's TypeScript MCP server. What standard should I hold the input checks, tool descriptions and error text to?**

The implementation quality checklist in the Node/TypeScript guide of Anthropic's mcp-builder skill (anthropics/skills), for projects already on SDK v1, covers all three. Every tool should validate input at runtime with a Zod schema using `.strict()` enforcement, and the schemas need proper constraints and descriptive error messages, as in this shortened version of the guide's example:

```typescript
const UserSearchInputSchema = z.object({
  query: z.string()
    .min(2, "Query must be at least 2 characters")
    .max(200, "Query must not exceed 200 characters")
    .describe("Search string to match against names/emails")
}).strict();
```

Tool descriptions should be comprehensive, with explicit input/output types, return value examples and complete schema documentation. Error messages should be clear, actionable and educational.